A GitHub MCP Server is a Model Context Protocol (MCP) server whose tools, each a schema plus a function, call GitHub. It suits a chat interface where users ask Claude questions like "What open pull requests are there across all my repositories?" Answering that requires tools that access GitHub's API. The developer connects their own server to the GitHub MCP Server as an MCP Client and avoids writing the GitHub integration tools personally.